Letting Claude work through tasks with no approval prompts, whether it is using a tool, editing a file or fetching a web page, is possible in Claude Desktop on 3P (third-party mode) but can put an organization's data at risk. Even then, a blocked tool remains blocked and a tool set to `ask` continues to prompt. The mode is called "Skip all approvals" and concerns tasks, not Code sessions. Administrators allow it with the boolean `skipApprovalsEnabled`, which is off by default and exists since version 20.3155.0.